# Annotated File Header: A Plain Chat Program with the Anthropic C# SDK

Three `using` directives are a good starting point for a console chat program that talks to Claude over the non-beta Messages API and handles failures.

```csharp
using Anthropic;
using Anthropic.Models.Messages;
using Anthropic.Exceptions;
```

**Line 1: the client.** `AnthropicClient` comes from the root `Anthropic` namespace, along with the SDK's top-level options. The line does not reach the platform clients. If the program were later pointed at Vertex, for example, `AnthropicVertexClient` would have to come from its own NuGet package and its own namespace.

**Line 2: the conversation.** Calls made through `client.Messages.*` use the non-beta request and response types, and this namespace holds them. The ones a chat program touches first are:

- `Model`, the model type
- `UserMessageParam` and `AssistantMessageParam`, the message types for the two sides of the conversation
- `ContentBlock` and `TextBlock`, the content types

A program that switched to `client.Beta.Messages.*` would need the types in `Anthropic.Models.Beta.Messages` instead.

**Line 3: the failures.** Exception classes sit in neither of the first two namespaces, so a `catch` clause needs this third import. `Anthropic.Exceptions` defines `AnthropicRateLimitException`, `Anthropic5xxException` and `AnthropicApiException`, among other exception types.

```csharp
try
{
    // call through client.Messages.*
}
catch (AnthropicRateLimitException) { /* handle */ }
catch (Anthropic5xxException) { /* handle */ }
catch (AnthropicApiException) { /* handle */ }
```

Removing line 3 leaves the client and message types intact but makes those three short names unresolved.